**Stopping telemetry in a running Claude Desktop on 3P app**

A restart prompt after a telemetry change does not mean that Claude Desktop on third-party (3P) keeps reporting until the user relaunches. From version 20.24353.0 on, an app that is already open goes quiet on the affected category soon after it next checks its configuration, even though it asks for a restart. This holds when `disableEssentialTelemetry` or `disableNonessentialTelemetry` is changed to `true`. For Claude Code sessions already in progress on the device, the key that applies to them is `disableNonessentialTelemetry`.